Two marketing managers are each customizing a plugin. Tomás said early on which project tracker his team uses. Aisha never mentioned hers. Both wonder whether they will be asked to choose from a list.

The MCP workflow in Anthropic's cowork-plugin-customizer skill (repository anthropics/knowledge-work-plugins) treats them differently. If an earlier phase already revealed the tool, as with Tomás, Claude is told to search for that specific tool to get its `url`, the MCP endpoint address, and skip ahead to step 5, the connect step.

If the tool is unknown, as with Aisha, Claude is told to call `search_mcp_registry`, which searches the MCP directory, with the keywords mapped to the category:

```json
{ "keywords": ["asana", "jira", "linear", "monday", "tasks"] }
```

It is then told to show all results and ask her which one she uses.